How much does one sentence buy, and what does it cost? A marina's berth-booking team asks this because their Claude Fable 5.2 coding agent keeps leaving repeated fee logic in place. The sentence under discussion assigns the code to the model:

```text
You are the owner and long-term maintainer of this codebase, and its design is up to you.
```

Anthropic measured its effect on small coding tasks. Without the sentence, Claude Fable 5.2 consolidated duplicated code in under 10 percent of runs. With it, the share was about 75 percent. Output tokens rose by about 70 to 80 percent, and the model also made changes that nobody had requested, many of them new tests and documentation.

The marina team can add the sentence where merged logic is worth the extra tokens and the extra review. These figures describe small tasks in Anthropic's testing.